**Q: I have five minutes before a Zoom Cobrowse demo. What should I sanity-check across the backend and the UI?**

The Zoom plugin's Cobrowse preflight runbook, in the anthropics/knowledge-work-plugins repository, lists three quick checks:

- The backend config endpoint returns the expected credential flags.
- The customer page shows a single Support PIN, taken from the SDK event. That event is the customer SDK's `pincode_updated`, the only source of the user-facing PIN.
- The agent page's join uses that same Support PIN and returns an actionable response rather than a generic 404.

The customer is the role that starts a Cobrowse session, and the agent is the role that joins it.